Narrowing chat project analytics to certain projects, members or RBAC groups is done with `dimension:value` pairs. Two pairs on the same dimension match either value, while pairs on different dimensions must all hold. On Get Chat Project Usage in the Claude API (Claude Enterprise plan, `read:analytics` scope), these pairs go in the `filter[]` parameter, up to 100 of them. Only `project_id`, `rbac_group_id` and `user_id` are accepted, and any other dimension causes a 400. The request below combines a group condition and a user condition with AND.

```
GET /v1/organizations/analytics/apps/chat/projects?filter[]=rbac_group_id:{id}&filter[]=user_id:{id}
```